**Q: We set `managedSourcesBehavior` to `"merge"`. Our server SSH allowlist is short and the one on the machines is longer. The stricter one wins, right?**

No. With `managedSourcesBehavior` set to `"merge"` in your highest-ranked managed source, Claude Desktop combines the server-managed `sshHostAllowlist` with the list on the computer. It can then allow a host that appears in only one of them, so a host found only on your longer machine list can get through.

This is an exception to the usual rule in Claude Desktop v3.1623.0 or later, under which a host must match each list you set. When you merge sources, give every source the same list of permitted SSH hosts.